# Blameless review: three Verified lines on the wrong MCP tunnel release

**Scenario.** An engineer upgrading a Claude Enterprise MCP tunnel stack on Kubernetes looked up the chart and image digests in the registry and ran the cosign check on them. It passed, but a colleague noticed before deployment that the digests belonged to an older release.

**What went right.** The engineer did run the check. Anthropic's release workflow signs the Helm chart and two images, `tunnel-gateway` (the proxy) and `tunnel-client`, yet Helm, Argo CD, and Docker never examine those signatures. Checking with cosign 3 or later is a manual duty before each install and each upgrade.

```bash
(
  set -- \
    --certificate-identity-regexp '^https://github\.com/anthropics/(mcp-gateway|tunnel)/\.github/workflows/publish\.yml@refs/heads/main$' \
    --certificate-oidc-issuer https://token.actions.githubusercontent.com
  for REF in \
    us-docker.pkg.dev/anthropic-public-registry/charts/tunnel@<chart-digest> \
    us-docker.pkg.dev/anthropic-public-registry/images/tunnel-gateway@<gateway-digest> \
    us-docker.pkg.dev/anthropic-public-registry/images/tunnel-client@<client-digest>
  do
    cosign verify "$@" "$REF" > /dev/null &&
      cosign verify-attestation --type slsaprovenance1 "$@" "$REF" > /dev/null &&
      echo "Verified $REF" || exit 1
  done
)
```

A reference earns its `Verified` line only after both cosign commands succeed, and the first failure ends the loop. With fewer than three lines, the release must not be deployed.

**What went wrong.** Older releases are signed too, so they pass. The output said nothing about whether these digests were current.

**Actions.**

1. Copy the chart version and the chart, gateway, and client digests from the MCP tunnel releases page, never from the registry. Each digest begins with `sha256:`.
2. Reuse those exact values in every later install command.
3. After three `Verified` lines on the correct digests, deploy by those digests.
4. This network uses a forward proxy, and the team's images for it were built on a different release. Build them again on the release being verified.